Two things must be in place before you can see the records of Anthropic's access to your Claude Platform data. First, switch on the Compliance API, whose Activity Feed holds the `anthropic_access` events from Access Transparency. Second, obtain credentials. Users of Claude Platform on AWS sign each request with their AWS credentials. Everyone else creates a key able to read the Activity Feed, which is an Admin API key or a Compliance Access Key.